Enforcing organizational standards consistently, repeatedly and automatically is the outcome that SonarSource attributes to a layered approach to code analysis. In SonarSource's account, the layers are built on deterministic verification, with AI-powered capabilities added as a complement. The product that works this way is SonarQube, and the claim appears in the listing for the SonarQube plugin in the Claude plugin marketplace.